Sunita's team builds on Claude Platform on AWS, and she uses Claude Code for help with her Claude API work. She prefers the `ant` command-line tool, but on her platform Claude Code's help used to arrive as SDK code or curl commands. She got into the habit of converting those by hand.

The `/claude-api` skill in Claude Code was updated for her case in version 2.1.304, released October 19, 2026. On Claude Platform on AWS, the skill was changed to use the `ant` CLI instead of falling back to the SDK or curl. If Sunita still sees the older fallback, the first thing to check is which version she has installed:

```
claude --version
```

On 2.1.304 or later she can use `/claude-api` in her session and drop the manual conversion.